# Locating an old email by describing it

"Find the email where Dana sent the revised term sheet" leads Claude to choose keywords from that sentence and look for them in the mailbox. Answers come back as citations, and selecting one opens the original message in Outlook for checking. Shared and delegate mailboxes are not supported. The feature is mailbox search in Claude for Outlook, available to Pro, Max, Team, Enterprise, and third-party platform users but not Free. It may fail when Chrome or Edge on the web, or the Microsoft Edge WebView2 Runtime on Windows, is at version 137 or earlier.